Both structured outputs (validated JSON responses from the Claude API) and strict tool use (`strict: true` on tools, which holds Claude's tool inputs to a schema) run on one grammar pipeline. The zero data retention terms for structured outputs therefore cover strict tool use too. Under those terms eligibility is qualified, restrictions apply to Covered Models, and only the JSON schema is cached, for up to 24 hours since last use.